When Claude Code summarizes a long conversation to free context, some detail may be dropped, and users can influence which parts are kept. One option is adding a section titled "Compact Instructions" to CLAUDE.md. The other is running the `/compact` command with a stated focus; for instance, `/compact focus on the API changes` steers the summary toward the API work.